Hugo supports an internal tool whose embedded Zoom meeting misbehaves on a tester's machine, and he sees no logging to work from. He also wants to know where the interface language is set. Both answers are display options of `client.init()` in Zoom Meeting SDK Web Component View. The boolean `debug` turns on debug logging, and since its default is `false`, it has to be enabled explicitly. The string `language` chooses the UI language and falls back to `'en-US'` when omitted.

```javascript
await client.init({
  zoomAppRoot: meetingSDKElement,
  language: 'en-US',
  debug: true,
});
```

In this call, `client` comes from `ZoomMtgEmbedded.createClient()`, and `zoomAppRoot` is the container element that holds the meeting.